**Two questions for the infrastructure team before Claude Sonnet 5.6**

Does the organization have a capacity commitment, and does the code call a regional endpoint on Google Cloud? A team leaving Claude Haiku 4.5 or Claude Sonnet 4, 4.5, or 4.6 for Claude Sonnet 5.6 should answer both. Where the commitment is for Priority Tier, capacity for the new model has to be planned without that tier. Where calls go through Claude Models on Google Cloud (Google managed), the regional endpoints need replacing.